**Applying to Anthropic directly and the empty status field**

Applying to Anthropic directly means that a customer has no eligibility mark for Enterprise Frontier Safeguards (EFS). Their `programs.efs` status can therefore be empty until Anthropic approves them. The platform has a single check to run: retrieve the individual user profile without any beta whose name starts with `user-profiles-`. Should the status remain empty, ask the customer where their application stands.